**What's the reliable way to keep one host off limits across all our Claude Tag channels? Also, could I block just a piece of it?**

A single block entry in the workspace's Bundle isn't a guarantee. A channel's Bundle can allow a host that its workspace's Bundle blocks, since channel Bundles come first in the order of precedence. To keep the host blocked everywhere, check every Bundle.

As for blocking a piece: a block domain entry matches every port, method, and path by default, and blocking only part of a host is less dependable and can break some tools. Remember too that domain entries don't cover every route to a host, such as a page opened with Claude's fetch tool. The Claude Tag API for managing entries is in beta, for Claude Enterprise organizations only.